Before launching a tool that digests academic journal articles, a developer needs a rough figure for the wording in a 20-page paper and wonders whether PDFs carry a surcharge on the Claude API.

They don't. PDF support is billed at standard API pricing, and no extra PDF fee is added. As for the text, what the system extracts from one page typically comes to 1,500–3,000 tokens, with content density deciding where a page lands. At those typical rates, 20 pages give about 30,000 to 60,000 text tokens.

That range leaves out the page images. Each page is also sent as an image of at most 1,568 visual tokens, which must be added to reach the full input count. Token counting can produce an estimate for an actual article.